**Order question: when I switch a mode on during a conversation, does the system message go before or after what the user typed?**

After. Anthropic's Python orchestration mode example for the Claude API toggles its mode with mid-conversation system messages, which are `{"role": "system", "content": ...}` entries inside `messages`. Each turn begins this way:

```python
self.messages.append({"role": "user", "content": user_input})
self.messages.extend(self._due_system_messages())
```

The helper `_due_system_messages` returns whichever notices are owed on that turn, possibly none.

There are two reasons for this order. Every cached byte ahead of the system message stays untouched, so the cached prefix survives the toggle. The order also satisfies the placement rule that a system message follows a user turn. Mid-conversation system messages are supported on particular models and platforms, so confirm support for yours before building on them.